**Spend cap emails in Linked billing**

Spend cap emails tell a customer how close an app is to its monthly billing limit in Linked billing, the Claude Platform beta feature that charges an app's Claude API usage to the customer's organization. Anthropic emails the customer's Admin and Billing members when spend reaches 80 percent of the cap and again at the cap. With a $200 USD cap, those points are $160 USD and $200 USD. A $0 USD cap is the exception and sends neither email.